**Three sentences, one-sentence asides, one quotation of the standard**

Three sentences is the ceiling for a block of type `paragraph` or `labeled`. One sentence is the most an aside can be before it must move into a separate `callout`. The lesson's standard appears as a quotation a single time, inside the target-standard callout, with its text drawn from `shared`. These limits apply to `differentiation.json` when it is rendered to Word documents, which Anthropic's `k12-lesson-differentiation` skill calls the Word path.